A front-end team shows a badge on chat replies that were written by the backup model. Their Python service sets the badge when it sees a switch event during streaming, and testers report replies from Claude Opus 4.8 that have no badge.

The service calls Claude Fable 5 with server-side fallback (beta `server-side-fallback-2026-06-01`, on the Claude API or Claude Platform on AWS). A stream served directly by the fallback model emits no fallback event, so events alone cannot settle the question. The definitive check is `usage.iterations` on the message returned by `stream.get_final_message()` in the Anthropic Python SDK, the same check used without streaming:

```python
with client.beta.messages.stream(
    model="claude-fable-5",
    max_tokens=1024,
    messages=messages,
    betas=["server-side-fallback-2026-06-01"],
    fallbacks=[{"model": "claude-opus-4-8"}],
) as stream:
    final = stream.get_final_message()

iters = getattr(final.usage, "iterations", None) or []
served = any(
    (i.get("type") if isinstance(i, dict) else getattr(i, "type", None))
    == "fallback_message"
    for i in iters
)
```

Setting the badge from `served` covers every case.